**Q: I saw a Code with Claude session about building agents in Microsoft Foundry. Is that a talk I'd just sit and watch, or do people actually build something?**

People build something. The Code with Claude session on building agents in Microsoft Foundry is listed as a hands-on workshop, not a lecture. Its description names three steps: attendees provision Claude in Microsoft Foundry, they use Claude Code to connect it to a real MCP server, and they put together a working agent. The stated result is that participants walk out with running code, along with a cupcake "to prove it."